**A key is a key, right? I just made one at platform.claude.com and plan to point it at Claude Platform on AWS.**

That key won't work there. Keys created in the standard Claude Console at platform.claude.com are for first-party Claude API access, and they don't work with the Claude Platform on AWS endpoint. This offering manages its API keys in the AWS Console, not the Claude Console.

To get the right kind of key:

1. In the AWS Console, open **Claude Platform on AWS → API keys**.
2. Click **Generate a key**.
3. Copy the key value.

Then set it as `ANTHROPIC_AWS_API_KEY`, or pass it when you create the SDK client.